A fund accountant named Aisha spends much of her week making sure account balances tie out and that each fund's calculated worth agrees with the official records. She asks whether an AI agent template exists for both jobs together.

General ledger reconciler does both. It is one of Anthropic's ten pre-built agent reference architectures for financial services, listed under finance and operations. It reconciles general ledger accounts, and it runs net asset value calculations against the books of record.

A reference architecture is a template that packages the skills, tools, and data connections a specific workflow needs. Aisha's firm can customize this one to its data sources and review steps. She could use it on her desktop as a plugin in Claude Cowork or the Microsoft 365 add-ins, or the firm could run it via Claude Managed Agents. In both cases she reviews and approves the outputs before anything moves downstream.